**On Claude Platform on AWS, which field identifies the caller behind a flagged message?**

I see two identifiers in the actor, and one has a session name that looks like a username.

**Answer:** On Claude Platform on AWS, a message read from the Safety Cases API (beta, part of the Compliance API) reports the sender in `actor` as a `federated_actor`, which names the AWS caller. The two fields differ:

* `provider.signed_principal` is the ARN of the IAM principal, and AWS signs it.
* `subject` is the caller's identifier.

Be careful with the session name. When `subject` is the ARN of a role session, the caller may have picked that name, so a value resembling a username doesn't prove who it was. Use your own logs of message IDs to find the prompt's author.